Async tools in the Claude Messages API take the form of the wait tool or tool results with `status: "running"`. Their retention depends on message threads. Used without a thread, they add no storage of their own, and they are eligible for zero data retention (Legacy ZDR and the beta EFS ZDR, Enterprise Frontier Safeguards). On a message thread, which is not ZDR eligible, the thread's retention applies to the entire conversation, including calls still running. Async tools are not HIPAA eligible.